An engineer building a supplier-contract comparison tool assumes he must copy Okta's public signing keys over to Anthropic by hand before his service can call the Claude API with Okta tokens.

Workload Identity Federation (WIF) can fetch them instead. WIF exchanges an Okta-signed JWT for a short-lived Anthropic access token, and a federation issuer is the resource that registers the Okta server with Anthropic. For Okta, use the custom authorization server URL with discovery mode:

```json
{
  "name": "okta-prod",
  "issuer_url": "https://acme.okta.com/oauth2/aus1a2b3c4d5e6f7g8h9",
  "jwks": { "type": "discovery" }
}
```

With `"type": "discovery"`, Anthropic reads Okta's `.well-known/openid-configuration` discovery document and fetches the JWKS (the set of signing keys) from the `jwks_uri` that the document advertises. These values work in the Claude Console's **Connect workload** wizard or through the Admin API.